Before signing in to the Claude API from a terminal or running CLI examples for Claude Managed Agents (beta), you need Anthropic's command-line tool installed. On macOS with Homebrew, use the tap:

```bash
brew install anthropics/tap/ant
```

On Linux, inside Windows Subsystem for Linux (WSL), or on macOS as an alternative to Homebrew, use curl:

```bash
curl -fsSL https://platform.claude.com/install/ant.sh | sh
```

Either command installs the tool, whose name is `ant`.